A platform engineer wrote careful instructions for the incident channel and added access for it, yet Claude's replies there ignore both. The channel is shared between the company's EU and US Slack workspaces, and both belong to the same Claude organization.

Claude Tag treats such a channel differently from a single-workspace one. When a channel is shared across several workspaces that all belong to one Claude organization, Claude works only with the access and settings on the **Slack** page at `claude.ai/admin-settings/claude-tag`, which apply in every workspace. Bundles, access, instructions, and memory added to a workspace or to that channel don't apply. The engineer can add what the incident channel needs on the **Slack** page, or handle the work in a channel that belongs to one workspace.